A used-bicycle marketplace turns sellers' rambling descriptions into records with brand, frame size and condition. Now and then a field goes missing and the database insert fails.

Structured outputs give guaranteed schema conformance for Claude's responses, meaning the output matches the defined shape. On January 29, 2026 the feature left beta on the Claude API for Claude Sonnet 4.5, Claude Opus 4.5 and Claude Haiku 4.5. Support for Haiku 4.5 had been added earlier, on December 4, 2025.

The January release brought expanded schema support, improved grammar compilation latency and a simpler integration with no beta header required. The setting lived at `output_config.format`.

Platform mattered: at that date structured outputs remained in beta on Amazon Bedrock and Microsoft Foundry. The marketplace, calling one of those three models on the Claude API directly, could use the feature with no beta header.